**Claude just called my search tool and I've found three matches. Do I paste their full JSON schemas back as text?**

No. In the client-side pattern of the Claude Cookbook recipe "Tool search with embeddings" (November 24, 2025), the application returns references instead of full definitions. A `tool_reference` is a content block that names one discovered tool. The list of these blocks becomes the `content` of the `tool_result` that answers the `tool_search` call. In Python:

```python
tool_references = [
    {"type": "tool_reference", "tool_name": "get_stock_price"},
    {"type": "tool_reference", "tool_name": "get_market_news"},
    {"type": "tool_reference", "tool_name": "calculate_compound_interest"},
]
result = {"type": "tool_result", "tool_use_id": block.id, "content": tool_references}
```

`block` is the `tool_use` block in which Claude called `tool_search`. The recipe's requests include the beta header `anthropic-beta: advanced-tool-use-2025-11-20`, which enables tool definitions in tool results.